**At what point do async tools get switched on in Claude Managed Agents? Using Go.**

They are enabled when you create the session. `anthropic.BetaSessionNewParams` has an `AsyncTools` field whose type is the union `anthropic.BetaManagedAgentsSessionAsyncToolsParamsUnion`. Set its `OfEnabled` variant to a pointer to an empty `anthropic.BetaManagedAgentsSessionAsyncToolsEnabledParams`:

```go
session, err := client.Beta.Sessions.New(ctx, anthropic.BetaSessionNewParams{
    Agent:         anthropic.BetaSessionNewParamsAgentUnion{OfString: anthropic.String(agent.ID)},
    EnvironmentID: environment.ID,
    AsyncTools: anthropic.BetaManagedAgentsSessionAsyncToolsParamsUnion{
        OfEnabled: &anthropic.BetaManagedAgentsSessionAsyncToolsEnabledParams{},
    },
})
if err != nil {
    panic(err)
}
```

Choosing the variant is what turns the feature on, so the struct has nothing filled in. The agent and environment referenced here have to exist before this call.